On Kubernetes, `dispatcher.retentionDays` is the value to edit when disabling idle cleanup for a rollback of self-hosted Claude Managed Agents. Idle cleanup deletes a session's `/workspace` files after a set idle time. The setting lives in the sandbox values files. First, note whatever value the new release's sandbox values files give it, so the limit can be put back later. After that, set it to `0` in every file that sets it, covering the old release's files as well as the new release's.